After a rebrand, a brand manager named Tomás wants to confirm that the company really switched its standard design system in Claude, and that nobody edited the old one along the way. An organization can have a default artifact for an artifact type, and a default design system is one example. The Claude Compliance API records any change to that choice as `claude_artifact_type_default_updated`.

```
GET /v1/compliance/activities?activity_types[]=claude_artifact_type_default_updated
```

The activity appears when the default is set and also when it is cleared. It does not indicate an edit: neither artifact named in the activity is itself modified by the change. Pinning a design system so that members see it in their picker is a different action, recorded as `claude_artifact_type_pin_updated`.